**`is_backgrounded` and `spawn_depth` on `task_started` events**

`is_backgrounded` and `spawn_depth` are two fields of the `task_started` event in the Claude Agent SDK for TypeScript. Version 0.3.238 added both of them to the `task_started` events of subagent tasks. The two fields differ in reach: `is_backgrounded` was also added to the events of background Bash tasks, whereas `spawn_depth` was added for subagent tasks. A host application that reads `task_started` events finds these fields from 0.3.238 onward.